**The bundled dataviz skill in Claude Code 2.1.309**

The dataviz skill bundled with Claude Code was updated in version 2.1.309 to accept APCA as a text-contrast measure, while keeping WCAG 2 ratios where AA conformance is required. It now says whether a label inside a colored chart fill should be white or near-black. Its palette validator scripts gained this function:

```
apca(text, background)
```